# How to connect Claude Enterprise to a security platform through the Compliance API

The Claude Compliance API lets a supported security or compliance platform receive your organization's Claude activity. For a Claude Enterprise organization, setup has two steps: get the API enabled with an access key, then connect the platform.

## Step 1: Enable the API and create a key

1. Ask your organization's Primary Owner to open **Organization settings > API** and turn on the Compliance API. No other role can switch it on or off.
2. On the same page, find **Keys** and click **"+Create key"**.

The role of the person creating the key sets its reach:

| Role | Sees the page | Compliance API toggle | Key scope |
|---|---|---|---|
| Primary Owner | Yes | Yes | Can cover every linked organization |
| Owner | Yes | No | Limited to their own organization |
| Admin | No | No | No access to the page |

An Owner can handle key creation for a single organization, but the Primary Owner is still needed to enable the API itself.

## Step 2: Connect your instance

Link your Claude Enterprise instance to a supported security platform. Setup guides are available for the integrations, so follow the one for the platform you chose.

## If you are a Claude Platform customer

The steps above are written for Claude Enterprise organizations. The Compliance API is also available to Claude Platform customers, and their route is to contact their Anthropic sales team. Reference documentation for the Compliance API is on Claude API Docs.